**Design note: storing telemetry destination workspace entries from the Claude API**

Our provisioning tool calls the Claude API's beta endpoint Add a Telemetry Destination Workspace and keeps a local record of the results. A telemetry destination receives spans from workspaces, and its workspace list controls which ones. This note sets out how the record is modeled.

**The object.** Each successful call returns a `BetaTelemetryDestinationWorkspace`, meaning one workspace on one destination's list. The example 200 response has four fields: `created_at`, `telemetry_destination_id`, `type`, whose value is `"telemetry_destination_workspace"`, and `workspace_id`.

**The key.** Entries carry no `id`. The combination of `telemetry_destination_id` and `workspace_id` is what identifies an entry, so the local table uses those two columns as a composite primary key.

**The meaning of a row.** A row can't be interpreted without the destination's list type, which is not among the four fields above. Under `include`, the row means that the destination covers the workspace. Under `exclude`, it means that the destination covers every workspace except this one. The tool therefore stores the destination's `workspaces.type` with the destination record and consults it whenever it reports coverage.

**Retries.** Adding a workspace that the list already contains leaves the list untouched and returns the existing entry. The tool can resend a request after a lost response and write the result under the same composite key.

**Capacity.** A list is limited to 1,000 workspaces, so the tool counts a destination's rows before planning further additions.